**Late results can carry `running` status**

A late result is a `tool_result` that an application sends for an async tool call after the call's first running result. On the Claude API it doesn't have to be final: as a running result, it delivers output while the work continues.

```json
{
  "type": "tool_result",
  "tool_use_id": "toolu_01",
  "content": "Job 12: 120 of 228 tests done so far. FAILED test_login",
  "status": "running"
}
```

Every update of this kind costs one request and one response from Claude. Output that arrives between requests should be collected and sent as a single block.